`RawMessageStreamEvent` is the type of every event in a Messages API stream in the Anthropic Java SDK, and `streamResponse.stream()` supplies those events. Two `flatMap` steps reduce them to text deltas, the fragments of Claude's text. The first keeps content block delta events, the second keeps deltas that hold text, and `text()` then gives the printable value.

```java
streamResponse.stream()
    .flatMap(event -> event.contentBlockDelta().stream())
    .flatMap(deltaEvent -> deltaEvent.delta().text().stream())
    .forEach(textDelta -> System.out.print(textDelta.text()));
```

`streamResponse` is the result of `client.messages().createStreaming(params)`.